**I'm writing a shared Terraform module for our Claude Managed Agents environments. Should the default open up package managers and MCP servers to save teams the trouble?**

Leave them out of the default. With the beta Anthropic provider, the starting point for an `anthropic_beta_environment` is limited networking with nothing added:

```hcl
resource "anthropic_beta_environment" "base" {
  name   = "team-base-env"
  config = { cloud = { networking = { limited = {} } } }
}
```

Three settings can be added: `allowed_hosts`, `allow_package_managers` and `allow_mcp_servers`. Each belongs in an environment only if that environment's job needs it, so a team whose agent installs packages adds `allow_package_managers` for its own case and the others don't inherit it. The resource's Terraform Registry page gives the exact form of each argument.